Ongoing governance practices for Claude Cowork complement the in-product controls, since some governance today requires manual processes outside Claude Cowork. Organizations should maintain an allowlist of approved connectors and send new requests through their standard change management process. They should run quarterly curation reviews, which champions (peer advocates for adoption) can drive, to archive stale skills and promote high-value workflows to official plugins. Data policies and audit cadences should be reviewed at each rollout stage as the user base expands.